Knowing what AI Fluency means and recognizing the shortcomings of generative AI are two things an educator should review before finishing Claude Academy's course for pK–12 teachers. Both subjects come up again at the very end, because they are among the topics of the Course Quiz that concludes AI Fluency for pK–12 Educators.